**Questions and answers: policy questions in Claude Tag, with and without a doc**

*Where does Claude Tag find the answer to a marketing policy question asked in Slack?*

When the answer is written in the team's connected docs, Claude reads it through a knowledge and docs connection, for instance Notion, Confluence or Google Drive. It replies in the thread where the question was posted. Typical questions are who approves a use of the logo, who owns customer stories and whether the company can sponsor an event.

*What happens when no doc covers the question?*

A person on the team answers in the thread. If the same question is likely to return, tell Claude to save that answer to channel memory, which holds what Claude remembers for the channel:

```text
@Claude remember for this channel: conference sponsorships are capped at $5,000, and the events lead approves each one.
```

*What does saving it change?*

The next colleague who asks about conference sponsorships gets the cap and the approver from memory, with no wait for the marketing team to respond.

*Does the saved answer work only for the person who saved it?*

No. "Remember for this channel" makes the entry apply to everyone's threads in that channel.

*The cap has changed. How is the saved answer corrected?*

Ask Claude to show what it has saved:

```text
@Claude what do you remember about this channel?
```

Then tell Claude to update the sponsorship entry with the new policy.